**Q: What's the mistake people make most often when integrating the Zoom CoBrowse SDK?**

Having two PIN values. The troubleshooting guide in the cobrowse-sdk skill of the Zoom plugin for Claude labels this the "Most Common Integration Mistake". The PIN is the code an agent uses to join a customer's session. In the failure case, the UI shows one PIN that comes from the backend or session record and another PIN that comes from the SDK event. The agent then gets `Pin not found` or `Cobrowse code not found`. The guide resolves the conflict in favor of the SDK event, treating `session.on("pincode_updated")` as the authoritative support PIN.